**In every OAuth integration I've built, the `access_token` from the code exchange belongs to the user who approved. Same rule for Claude's Linked billing?**

There's an exception. Linked billing (beta, part of Claude Platform OAuth) lets customers pay for their Claude usage in your product through their own Claude organization. If a customer approved only the deprecated scope `org:billing_attribution`, which apps created before `billing:attribution` can have, that customer has no token of their own. The code exchange still returns an `access_token`, but it isn't a customer's own access token, and you must not use it as one. Bill that customer as your app's operator service account, which is your back end's identity. Check which scope the customer approved before treating the returned value as theirs.